According to its listing in the Claude marketplace, the Stewdio plugin is for designing and editing motion graphics and visual assets. The listing names four kinds of work that can be created with it: product launch animations, feature explainers, animated UI demos and brand assets. Each starts as a description given to Claude and is then refined in Stewdio's visual editor.